**Case study: a stock-lookup tool that failed before any request left the machine (Anthropic Java SDK)**

A team added an inventory tool to a service that calls Claude through beta Messages. They modeled it the way the Anthropic Java SDK expects: a class whose fields are the tool's parameters, described with two Jackson annotations. `@JsonClassDescription` explains the tool as a whole, and `@JsonPropertyDescription` explains one parameter.

```java
import com.fasterxml.jackson.annotation.JsonClassDescription;
import com.fasterxml.jackson.annotation.JsonPropertyDescription;
import java.util.Map;

@JsonClassDescription("Look up stock levels in a warehouse")
static class CheckStock {

    @JsonPropertyDescription("The warehouse code")
    public String warehouse;

    @JsonPropertyDescription("Quantity wanted per item")
    public Map<String, Integer> wanted;
}
```

The call `addTool(CheckStock.class)` on the beta `MessageCreateParams` builder threw an `IllegalArgumentException`. The exception came from the SDK itself. Unless told otherwise, `addTool()` inspects the JSON schema derived from the class and throws for anything its check disallows. A `Map` field is one such thing, and the keyword `minimum` is another.

The team then had to remember that two rule sets exist. The Claude API supports a subset of JSON Schema, and the SDK's local check resembles that subset without matching it exactly; the local check also rejects `pattern` and `default`, for example. One way forward is to remove the construct from the class. The other is to skip the local check for this single tool and let the API do the checking:

```java
import com.anthropic.core.JsonSchemaLocalValidation;
import com.anthropic.models.beta.messages.MessageCreateParams;
import com.anthropic.models.messages.Model;

MessageCreateParams.Builder createParamsBuilder = MessageCreateParams.builder()
    .model(Model.CLAUDE_OPUS_5_6)
    .maxTokens(2048)
    .addTool(CheckStock.class, JsonSchemaLocalValidation.NO)
    .addUserMessage("Do we have 40 bolts in warehouse B?");
```

The second argument moves the check to the API rather than guaranteeing acceptance. It applies only to the tool it accompanies, so other classes added with the one-argument `addTool()` are still checked locally.